**The `path couldn't be checked` error**

`path couldn't be checked` appears when Claude Code asks the operating system whether a plugin path exists and receives an error other than "not found". Claude Code then doesn't load whatever the path names. The damage depends on the path. For a default component location, such as the `skills/` folder, `monitors/monitors.json`, or a `SKILL.md` at the plugin root, the plugin's other components load normally. For the plugin's own directory, nothing from that plugin loads.